A bare list is the final form of a coded encounter: one procedure code per line, no duplicates, no surrounding text, and nothing except codes that belong on the claim. Claude is told to produce that list after its tool calls, meaning the code searches and confirmations, are done. The format is specified in the third step of procedure-coding, the skill for CPT and HCPCS Level II coding in Anthropic's anthropics/healthcare repository.